**Which Secret holds what in a Kubernetes install of a Claude Enterprise MCP tunnel? I want to know what I'm deleting.**

One Secret comes from setup; the others are ones you created:

| Secret | Contents |
| --- | --- |
| `mcp-tunnel` | The certificate authority (CA) and server certificate that setup stored |
| `tunnel-connect` | The connect token |
| `tunnel-setup` | The setup token |
| `tunnel-ca` | A CA you supplied |
| `tunnel-tls` | A server certificate you supplied |

Treat these names as a starting point. A name changes when a connect token or your own CA is replaced, so list what really exists before deleting anything:

```bash
kubectl -n mcp-tunnel get secrets
```